**Bug report: test outcome sent under the wrong ID (async tools, Claude Messages API)**

**Background.** A coding agent on `claude-opus-5-6` uses async tools, which keep a slow custom tool call open until the application sends its outcome. The `run_tests` call had the ID `toolu_01`, and the application answered it with `status: "running"`. The model then replied with one assistant message containing text and a call to the wait tool, which it uses when it has nothing else to do or say until a result arrives:

```json
{ "role": "assistant", "content": [
  { "type": "text", "text": "The tests are running." },
  { "type": "tool_use", "id": "toolu_02", "name": "wait", "input": {} }
] }
```

**What the loop sent after the tests finished.**

```json
{ "role": "user", "content": [
  { "type": "tool_result", "tool_use_id": "toolu_02", "content": "227 passed, 1 failed: test_login" }
] }
```

**Defect.** The `wait` call is a separate call with its own ID, `toolu_02`. The message answers it and says nothing under `toolu_01`. An async call counts as running until its final result, a `tool_result` block for that call without `status: "running"`, is in `messages`. In this history `run_tests` therefore remains running.

**Fix.** Send two blocks. A single `user` message can carry both:

```json
{ "role": "user", "content": [
  { "type": "tool_result", "tool_use_id": "toolu_02", "content": "A result arrived." },
  { "type": "tool_result", "tool_use_id": "toolu_01", "content": "227 passed, 1 failed: test_login" }
] }
```

The first block answers `wait` with a short text. The second block names the original call and has no `status: "running"`, so it ends that call and delivers the outcome where it belongs.

**Note for the owner.** The fix goes in our hand-written tool loop. The SDK's tool runner doesn't support async tools, and the feature requires Claude Opus 4.8 or a newer model.